Prophecy DataGPT, Prophecy's Claude plugin for governed data work, runs on the data platform a company already owns, the company says. Three platforms are named: Snowflake, Databricks and BigQuery. According to Prophecy, everything runs there and no separate engine is involved. The point appears among the benefits it lists for data teams and IT.